**Wording the request for loss patterns**

A product marketing manager, Tomás, suspects that three rivals keep beating his team for different reasons. His first request to Claude, "tell me about our competitors," named no deals, no dates and no vendors.

A prompt for a battlecard library (a set of per-competitor sales reference sheets) can name the deals, the period, the field and the outside research. With his CRM connected to Claude and Web Search available, Tomás writes:

```
Pull the closed-lost deals in our CRM from the last 6 months where DataGuard, BackupPro, or SecureVault appear in the competitor field. Read the deal notes for each competitor and tell me what patterns you see for each one. Search the web for their websites, G2 reviews, and recent positioning to find additional information.
```

Closed-lost deals are those that ended without a sale. The request combines internal notes with public information on each competitor.